Anything that depends on data from the same hour cannot run on a file that arrives once a day. An owner should hear that from Claude directly, not find it out later through use. This delay, or latency, is named as the chief drawback of the scheduled export path, in which a tool sends out a file on a regular timetable, by the build-connector skill of Anthropic's Small Business plugin in the anthropics/knowledge-work-plugins repository.